**Q: Someone on my team mentioned doing an "engagement census" on our Claude API agent. What is that, and when do we do it?**

It is a count of which scaffold instructions, the workflow rules wrapped around the agent's task, are really being followed. Do it before editing any of them. For every instruction, identify the artifact it demands and count that artifact across transcripts you already have. Next, subtract the prompt's own occurrences of the marker. Skipping the subtraction lets static prompt text pass as model engagement. As an illustration, if a marker appears once in the prompt, the prompt is logged in each of 40 transcripts, and your search finds 40 hits, the corrected count is zero and the instruction is being ignored.